**Connectors versus uploaded CSV files in Claude.ai**

Connectors give Claude access to the current data in a user's tools, while a CSV file uploaded to Claude.ai is a static snapshot. With the HubSpot connector in place, a user who needs an update can ask Claude to pull the latest Q4 data and generate a report with the newest numbers. No file has to be exported again.